Top-level `cache_control: { type: "ephemeral" }` on `client.messages.create` turns on automatic caching in the Claude API. With this parameter set on the request itself, the last cacheable block in the request is cached automatically, and no individual content block has to be marked. This is the recommended approach to prompt caching. In the TypeScript SDK it appears beside `model` and `max_tokens`:

```typescript
const response = await client.messages.create({
  model: "claude-opus-5-6",
  max_tokens: 16000,
  cache_control: { type: "ephemeral" }, // auto-caches the last cacheable block
  system: "You are an expert on this large document...",
  messages: [{ role: "user", content: "Summarize the key points" }],
});
```